**A handler that counts on a thinking block**

Response handlers written for a thinking budget on Claude Opus 4.6 could assume a thinking block opened each assistant turn, since extended thinking behaves that way. After migration the block may be absent, and a handler that requires it has to change. Checking each block's type works in both cases. With the Anthropic Python SDK, where `response` comes from `client.messages.create`:

```python
for block in response.content:
    if block.type == "text":
        print(block.text)
```

The variability comes from adaptive thinking, the Claude API mode where thinking occurs only if the request warrants it.